Samir has just finished going through Claude's fix for a pagination error in his team's support dashboard. The edits look right, and his usual next move is to leave the chat, write a commit message, and set up a request for his teammates to review.

In the Claude Code VS Code extension, he can hand that step to Claude. When he is done reviewing, he asks Claude in the prompt box to commit the edits or to open a pull request:

```text
Commit these edits and open a pull request
```

Review comes first. Samir can run **Claude Code: Review Session Changes** from the Command Palette to read a read-only diff of the files Claude edited in the session. That tab can omit some files, such as those changed only by shell commands.